`classify_support_request(ticket_contents)` defines the boundary between a support system and Claude in Anthropic's Python ticket routing example. Its input is the ticket text as a string. Its output is two values: a one-sentence summary of the request and the intent, which is the category label Claude assigned.

```python
summary, intent = classify_support_request(ticket_contents)
```

Defining this signature is the first step of deploying the classification prompt. One exception applies: where an automation based on traditional ML already exists, the wrapper takes on that automation's signature instead.